Projects left over from the closed claude.ai/design site face deletion, and users who still have them can move or download them before that happens. Anthropic closed that site on December 14, 2026, once Claude Design worked inside Claude. For instructions on both options, moving a project and downloading it, Anthropic directs users to the Help Center.